An engineer maintains a warehouse inventory-reconciliation agent that runs as Managed Agents sessions. Nightly spot checks are simple and month-end audits are hard, so she wants different amounts of work from Claude. A colleague suggests slipping in a `system` message carrying `output_config.effort`, as his Messages API chatbot does.

That technique, per-message effort, is a beta feature of the Messages API, and Managed Agents does not offer it. The supported route there works at the session level: override the agent's model settings to set the effort for that session. She can therefore give the audit session one level and the spot-check session another. Changing the level partway through a conversation with a `system` message remains a Messages API option, on supported models and with the `mid-conversation-output-config-2026-07-01` beta value.